A memory error in a veloVI RNA velocity analysis is put down to a large dataset, and noisy streamlines are put down to including too many genes. That is the diagnosis in the troubleshooting table of the veloVI reference, part of the scvi-tools skill in Anthropic's bio-research plugin. Each problem is solved by reducing one value: `batch_size`, an argument of the model's `train` call, for memory, and `n_top_genes`, an argument of `scv.pp.filter_and_normalize`, for the noise.